A property management company wants to load 3,000 building names as label choices and then label 800 Claude projects. The developer planned to upload everything in two large requests and expected the job to finish at once.

Project tags in the Claude Admin API (beta, header `ce-project-tags-2026-10-09`) work one item at a time. Each request names one project or adds one value. Under `https://api.anthropic.com/v1/organizations/apps`, the job uses:

```
POST /project_tag_keys/{project_tag_key_id}/values
POST /projects/{claude_project_id}/tags
```

That makes 3,000 requests to add the values and 800 to tag the projects. All of them count toward the organization's Admin API rate limit, so she should count the requests up front and pace the job to fit within it. One request to set tags can carry up to 64 tag keys, removals included, so grouping a project's changes keeps the total down.